Halfway through a quarterly forecast in Excel, a finance analyst notices that the link from Claude to the company's internal data tool is marked as failed. The help desk asks what the error says, and she can't find one.

Her company deploys Claude for M365, the Claude add-ins for Excel, PowerPoint, Word, and Outlook, through Amazon Bedrock. The link is a connector, an MCP server that her admin configured. "Connection failed" means the add-in couldn't use that server from her machine. To read the error, she does the following:

1. Select the + button at the bottom of the chat pane.
2. Select Connectors.
3. Read the error under the connector marked "Connection failed".

The wording is worth copying exactly, since "Failed to fetch" and an HTTP 401 message lead to different fixes.